**Q: I joined a team plan and my Claude for M365 history disappeared. Did joining delete it? A friend saw the same when his company changed how the add-in connects.**

Your conversations are hidden and remain on disk under the previous organization. Claude for M365 lists only conversations that match your current organization, so joining or leaving a team plan makes earlier ones stop appearing.

Your friend's case is an identity change. When a deployment moves between a Claude account sign-in and a third-party platform, in either direction, earlier conversations stay on disk under the previous identity, and the add-in has no path to reach them. A move from a third-party platform to the Enterprise Admin Console is the exception and follows its own rules. Changing connection mode deletes nothing in Excel, PowerPoint, or Word, but Outlook conversations can be deleted.